**Q: I call `MediaRecorder.start(timeslice)` once and upload each blob to Zoom Scribe. Chunk 1 transcribes, the rest come back empty. Every chunk should be a usable file on its own, shouldn't it?**

No, that assumption is the likely bug. The Scribe runbook in the partner-built Zoom plugin for Claude says not to assume that later chunks from `MediaRecorder.start(timeslice)` will always be independently transcribable. Its decision tree lists your exact symptom, where chunk 1 works and chunk 2 onward is empty, and attributes it to a recorder/container boundary issue. The fix is to rotate the recorder, meaning that you restart it for each chunk, so that every blob you upload from browser microphone capture is a standalone file.